`compact-2026-09-04` has to be sent on more requests than the one that asks for a summary. It is the beta header of on-demand compaction, the Claude API feature that condenses a conversation into a signed `compaction` block holding summary text and a signature. The summarization request needs the header, and so does each later request whose `messages` include that block. A conversation that continues for ten more turns with the block at the front sends the header on all ten.